Noticing that your Amazon S3 bucket has failed under the Enterprise Frontier Safeguards beta takes direct observation: send requests, and look for new objects under `slab/` or `safeguards-data/slab/`. The Admin API's check fields for customer-owned storage aren't enough by themselves. On a day when Anthropic's check ends without a result, they keep their earlier values, so a broken bucket can still report a pass. Those fields are `last_checked_at` and `healthy`, which can go on reading `true`.